**Q: I just became a Lead of an MCP working group. When are status reports due, and where do I post them?**

Working groups in the Model Context Protocol (MCP) project report four times a year. Your group posts a quarterly update at the end of January, April, July and October. The update is a document, and it belongs in your group's own GitHub Discussions category, so a message in the group's Discord channel does not take its place. This schedule is one of the operating rules that every MCP working group follows, and a group's charter cannot override those rules. It applies only to working groups, the groups that build concrete solutions such as Specification Enhancement Proposals (SEPs) or reference implementations.